A clinical operations lead manages two projects, a surgical tool and an oral medicine. She wonders whether both will go through the same regulatory lookups, and in what order the work on the tool happens.

They will not share the same path in the Clinical Trial Protocol skill, a Claude Code skill in Anthropic's anthropics/healthcare repository. Its device-specific regulatory research runs only if `intervention_type` in the intervention metadata is "device". The medicine goes to a separate drug and biologics step instead.

For the surgical tool, the workflow starts with Step 2A.1, device classification, where the skill tells Claude to query the FDA Product Classification Database. Step 2A.2, the pathway decision, comes next. Classification is first because the pathway decision branches on whether the device is Class I, II or III.